A journalist writing a history of how language models entered programming tools needs a date and a founder's stated aim for one of the early companies. For Bito, the date is 2023, the year it launched its AI-powered developer agents. Anthropic's case study on Bito describes the company as an early pioneer in bringing large language models into code-writing environments. The aim comes from Amar Goel, CEO and Co-Founder of Bito: "When we started building Bito, our main objective was to seamlessly integrate AI into software developers' everyday workflows, increasing productivity and efficiency in writing excellent, clean code." The journalist can therefore place Bito's launch in 2023 and quote Goel on the goal of fitting AI into work that developers already do each day.